**Is HIPAA status decided feature by feature?**

*Experienced with the Claude API, newer to agents. I'd expect each piece of Claude Managed Agents to get its own HIPAA verdict. Where do webhooks land?*

There is one verdict for the whole product, and it is "Not eligible". The HIPAA status of Claude Managed Agents applies to all Managed Agents sub-features, so it isn't settled piece by piece. Webhooks, the beta notifications your HTTPS endpoint receives on events such as `session.status_terminated`, are one of those sub-features and are therefore not HIPAA eligible.

No exception accompanies the HIPAA status. The carve-out you may have seen for self-hosted Managed Agents under Legacy ZDR concerns zero data retention (ZDR), a separate data handling program, and leaves HIPAA eligibility unchanged.